**One of our tools triggers a production deploy. Can I get async working first and think about safety afterward?**

Reverse that order. Safe handling of async tool output is something to work out before you build with async tools on the Claude Messages API, the feature where your application answers a slow call right away and sends the real result later.

Two kinds of tools call for this care. The first returns text from outside your control. The second takes a risky step, such as a deploy or a payment, and that's the case where safe handling matters most. Your deploy tool is in the second group. Anthropic's guide titled "Handle async tool output safely" covers the topic and is meant to be read before you start building.